To tell a Claude Managed Agents (beta) agent when to run on its own, you supply two things: a recurring pattern and the place whose clock the pattern follows. The pattern lists minute, hour, day-of-month, month and day-of-week, which is ordinary five-field POSIX cron, and it goes in the scheduled deployment's `schedule.expression`. The place is written as an IANA identifier such as `"America/Los_Angeles"` and goes in `schedule.timezone`. If you are unsure that a pattern is well formed, build or check it in the Claude Console, which offers cron generation and validation.